Horoscope-style daily tips for a gardening newsletter need testing, and the developer is tired of escaping quotes in hand-written JSON each time he tries a prompt from his terminal.

The `ant` CLI from Claude Platform sends a message with flags instead. One command installs it:

```bash
curl -fsSL https://platform.claude.com/install/ant.sh | sh
```

Another asks Claude Opus 5.6 for a reply:

```bash
ant messages create \
  --model claude-opus-5-6 \
  --max-tokens 1024 \
  --message '{role: user, content: "Hello, Claude"}'
```

Spelling needs care when he ports his old requests. In a raw Messages API JSON body the field is `max_tokens`, with an underscore. On the command line the flag is `--max-tokens`, with a hyphen. The JSON body also has a `messages` array, while this command uses the singular `--message` flag holding a `role` and `content`. On his own machine, he authenticates by signing in with the CLI.